Flexible deployment is one of the capabilities that Anthropic's Code Modernization Playbook tells organizations to assess in an agentic coding solution. The playbook states that enterprise development teams require flexibility in deployment options. Tools must therefore operate effectively in terminals, integrate with IDEs (integrated development environments), or run as headless CLI (command-line interface) tools for automation scenarios.